A past month's report by project or project tag from the Usage and Cost Analytics API (beta, Claude Enterprise) isn't final just because its rows add up to the total. The month's total for a project or a tag value can still change, and no fixed date marks it as final. Save each month's report, then request the same month again later and compare the two to see whether its rows changed.